The chain-seams guide in Anthropic's Small Business plugin sorts the defects found at the joins between chained skills into three shapes, listed "in the order they bite." The first is one number passed between two skills that measure different universes, such as whole-company revenue and online revenue. The second is a recurring cadence that the owner was told about but that nobody actually set. The third is times that come out wrong by hours because of time zones.